Volunteer sign-up for a food bank involves a comments box, a shift dropdown and an "I can drive" checkbox. The coordinator's agent handles the comments box well but needs several clicks for the other two.

Claude's browser use tool (`browser_toolset_20260801`) fills fields in two ways. `type` enters its literal `text` string at the current focus, so the intended field has to be focused first. `form_input` sets a form element's `value` directly and points at the element by reference, a tag such as `[ref_2]` from `read_page` or `find`.

The `value` is a `string`, `number` or `boolean`. The checkbox takes a `boolean` such as `true`. The dropdown, a select element, takes either an option's value or its visible text, for example `"Saturday morning"`. The application runs these calls in its own browser; Anthropic runs none of them.